The Quarkus Agent plugin, which Quarkus makes and the Claude plugin marketplace lists, is an MCP server whose tools cover five areas. These are project scaffolding, dev mode lifecycle, extension skills, Dev MCP proxy, and documentation search. AI coding agents use the tools when working with Quarkus applications.